When an agent in Claude Managed Agents writes a program that runs many other agents and merges their results, and then starts that program, it relies on a capability that is in beta whichever model is in use. Choosing a different model does not change the status, since beta applies to all of them. The capability is called dynamic workflows: the program is a workflow, and each execution of it is a workflow run.